At the top of a first PHP script for the Claude API come four lines: one that loads `vendor/autoload.php` and three `use` statements, for the client, the model constants and the text block class.

```php
<?php
require 'vendor/autoload.php';

use Anthropic\Client;
use Anthropic\Messages\Model;
use Anthropic\Messages\TextBlock;
```

Those classes belong to the Anthropic PHP SDK, which has to be installed first. A single Composer command does that, requesting Guzzle version 7 together with the SDK package, `anthropic-ai/sdk`.

```bash
composer require "anthropic-ai/sdk" "guzzlehttp/guzzle:^7"
```